# Scope and identity in workload authorization grants

In self-hosted Claude Managed Agents, a workload authorization grant (beta) is a short-lived JWT that names an agent, which the server exchanges at an authorization server for an OAuth token. Two questions arise at that exchange: whether the agent is allowed, and which scope it may have.

Identity is settled at the authorization server. For a particular MCP server and scope, it must allow the agent's ID and the ID of every subagent that calls the MCP server.

Scope is requested in the vault's `wag` credential as a space-separated list. Omitting it leaves access to the authorization server's rules; Keycloak deployments should always set it. The credential is created with a `POST` to the vault's credentials path. This version suits single sign-on, where a bearer token takes the place of the `x-api-key` header:

```bash
curl -sS --fail-with-body "$ANTHROPIC_BASE_URL/v1/vaults/vlt_011CZkZDLs7fYzm3hXhGLUvx/credentials" \
  -H "Authorization: Bearer <token>" \
  -H "anthropic-version: 2026-10-21" \
  -H "anthropic-beta: managed-agents-2026-04-01,self-hosted-2026-12-01" \
  -H "content-type: application/json" \
  -d '{"display_name": "Tickets", "auth": {"type": "wag", "mcp_server_url": "https://mcp.example.com/tickets", "scope": "tickets:read"}}'
```

Each question has a matching negative test. An agent unknown to the authorization server, run with the same MCP entry and vault, should leave `cause` `grant_refused` and `answer` `invalid_grant` in the server logs under its session ID. The allowed agent, run with a test vault whose credential adds only an existing scope that the agent can't have, should leave `grant_refused` with `invalid_scope`. Without that log result, the scope test counts as passed only when the administrator confirms that the issued token lacked the scope.